# How to expose an MCP TypeScript SDK v2 server beyond localhost

These steps apply to a Model Context Protocol (MCP) server running on Express with SDK v2. They assume `nodeHandler` is `toNodeHandler(createMcpHandler(createServer))`, where `createServer` is your server factory.

**1. Name the hosts you serve.** On localhost binds, `createMcpExpressApp()` validates `Host` and `Origin` headers, which blocks DNS rebinding attacks; it also installs `express.json()`. When you bind all interfaces, list your hostnames in `allowedHosts`.

**2. Write a token verifier.** The handler from `createMcpHandler` checks no tokens. Supply an `OAuthTokenVerifier` whose `verifyAccessToken` method returns an `AuthInfo` object. In the code below, `verifyWithYourAuthServer` is a placeholder for JWT verification or token introspection against your authorization server. Include `expiresAt`, because a token with no expiry is rejected.

**3. Put `requireBearerAuth` before the route.** Its `expectedResource` option is compared with the `resource` your verifier returns, so only tokens issued for this server pass and a token meant for another service is refused.

```typescript
import { createMcpExpressApp, requireBearerAuth, type OAuthTokenVerifier } from "@modelcontextprotocol/express";
import { OAuthError, OAuthErrorCode, type AuthInfo } from "@modelcontextprotocol/server";

const serverUrl = new URL("https://mcp.example.com/mcp");

const verifier: OAuthTokenVerifier = {
  async verifyAccessToken(token): Promise<AuthInfo> {
    const claims = await verifyWithYourAuthServer(token);
    if (!claims) throw new OAuthError(OAuthErrorCode.InvalidToken, "Unknown or expired token");
    return {
      token,
      clientId: claims.clientId,
      scopes: claims.scopes,
      expiresAt: claims.exp,
      resource: new URL(claims.aud)
    };
  }
};

const app = createMcpExpressApp({ host: "0.0.0.0", allowedHosts: ["mcp.example.com"] });
const requireAuth = requireBearerAuth({ verifier, requiredScopes: ["mcp"], expectedResource: serverUrl });
app.all("/mcp", requireAuth, (req, res) => void nodeHandler(req, res, req.body));
```